**Printing Claude's reply once the tool output is in**

To show a user what Claude said after a tool ran, a Python program needs a string, while the Messages API follow-up response offers an array of content blocks. Getting the string takes two moves with the Anthropic SDK. The program first finds the block whose type is `"text"` in the response that followed the `tool_result`, stored here as `followup`. It then reads the `.text` attribute, so the reply is `final_text.text`.

```python
final_text = next(block for block in followup.content if block.type == "text")
reply = final_text.text
```